When members of a research group on the Claude Team plan for scientists want to start using Claude Science, the person to ask is the organization's Owner or Primary Owner. Someone in one of those two roles opens Organization settings, goes to Claude Science, and enables it there. The plan already covers Claude Science on every seat, so the remaining requirement is that setting.